**Thought Managed Agents web search had no settings at all**

*Since it's on by default in Claude Managed Agents, I figured it was take it or leave it. My travel agent needs results for the user's area and should avoid a few sites.*

Both needs are configurable. The agent toolset has a `web_search` entry, and that entry is where the settings go. Set `blocked_domains` there for sites to keep out, or `allowed_domains` if you would rather list the only sites to include. The same entry accepts `user_location`, which localizes search results.

Some Messages API features are absent, though: web search on Managed Agents comes without `max_uses`, `citations` or `cache_control`.